The Admin keys page in the Claude Console, at https://platform.claude.com/keys/admin-keys, is where a Console Admin API key is deleted. That key is a stored secret that belongs to a Claude Console organization, not to a person, and it reaches the whole organization. When replacing one, use this page for the final step, after the program has switched to the new key and its calls succeed. An Enterprise Admin API key is deleted elsewhere, on the API settings page in claude.ai.